Lua LSP is a Claude Code plugin whose language server starts on its own. Once the plugin is installed, the Lua Language Server activates automatically when working with `.lua` files. The user then asks Claude for help with Lua code, and Claude draws on the server for completions, error detection and navigation.